**Does it matter whether I revoked by profile or by connection when deciding how soon to retry a 503 on Claude Platform OAuth?**

Yes, the deadline differs. A revocation request sent with `connection_id` can be retried at any time. One sent with `user_profile_id` should be retried within a day.

A `user_profile_id` retry made after a day still ends active connections. It doesn't revoke what's left of the connections that the failed request ended, such as their OAuth tokens. To revoke those leftovers, send each stored `connection_id` to `https://auth.claude.com/v1/oauth/revoke`, one per request.

That cleanup depends on having the IDs, so store `connection_id` at the code exchange: only the `authorization_code` grant returns it. Claude Platform OAuth is a Beta Service, and behavior can change.